Getting the newest Claude Code version through Homebrew requires choosing the right cask, because Homebrew offers two of them. A version roughly one week behind the latest release is typical of the stable channel, which the plain `claude-code` cask follows. Anyone who wants the most recent release instead should install the other cask, `claude-code@latest`:

```bash
brew install --cask claude-code@latest
```